Suppose a file has already been uploaded and should be mounted at `/data.csv` in a Claude Managed Agents session that is about to be created. The Ruby SDK handles this at creation time. Describe the file with a hash holding its type, file ID and mount path, then pass it next to `agent: agent.id`, `environment_id: environment.id` and, as shown here, `async_tools: {type: "enabled"}`. That hash belongs in the `resources` array of `client.beta.sessions.create`.

```ruby
client.beta.sessions.create(
  agent: agent.id,
  environment_id: environment.id,
  async_tools: {type: "enabled"},
  resources: [{type: "file", file_id: file.id, mount_path: "/data.csv"}]
)
```